**`skillCreationEnabled` in Claude Desktop**

`skillCreationEnabled` is a boolean key in Claude Desktop's managed configuration, described as "Allow user-created skills". It first shipped in v1.25927.0, released 2026-08-04. The MDM key for plist or registry deployment uses that name as is. In JSON, for a local file or bootstrap remote configuration, the field keeps its name and sits inside `workspace`:

```json
{
  "workspace": {
    "skillCreationEnabled": "<boolean>"
  }
}
```